**I removed a Claude Tag channel's resource block from my config, and now the plan itself errors out. I never enabled any safeguard. What's blocking it?**

That's `deletion_protection`, an argument of `anthropic_beta_claude_tag_slack_channel`. You don't have to enable it: it starts out on for every channel resource, whether you declared the channel fresh or imported it.

As long as it's `true`, the plan fails for each action that would destroy the resource: running `terraform destroy`, deleting the resource block, or changing the `slack` argument. Destroying the resource removes the channel from Claude Tag with its sessions and memory, irreversibly.

To keep the channel and only stop managing it, use a `removed` block, which protection allows. This applies to the Claude Tag API beta, limited to Claude Enterprise organizations.